Before a Windows app on the Zoom Meeting SDK can start, stop or monitor a local recording, it needs the recording controller, an object of type `IMeetingRecordingController`. The app gets that object from the meeting service, `IMeetingService`. As the partner-built Zoom plugin's local recording guide shows, the call that hands it over is `GetMeetingRecordingController()`:

```cpp
IMeetingRecordingController* g_recordController = nullptr;

void initializeRecording(IMeetingService* meetingService) {
    g_recordController = meetingService->GetMeetingRecordingController();
}
```